**Where a Claude Code hook's permission change gets saved**

A permission change made by a Claude Code `PermissionRequest` hook, such as a new allow rule, can be written to one of three settings files or to none. Saving to `~/.claude/settings.json` uses the value `userSettings`, saving to `.claude/settings.json` uses `projectSettings`, and saving to `.claude/settings.local.json` uses `localSettings`. To leave every settings file untouched, the value is `session`. Each permission update entry states its choice in the `destination` field.